**Claude's response got cut off by `max_tokens` in the middle of a tool call, so I dropped it. Now a result for an async call has arrived. Where does it go?**

It goes in the `user` message that you sent last. With the response left out, that message is still the end of `messages`. The same applies when you omit an empty response.

The Claude API permits only one result per call in a message, so look at what's there. If the message holds nothing for this call, add the new result, whether it's running or final. If it has a result for the call already, you can't add a second.

Leave the other blocks untouched. That includes the answer to a `wait` call, which stays even beside a new result because it says how that wait ended.